Which model makes a large repeated prompt cheapest? A legal-research startup resends the same long body of case summaries with each query, and its cost estimate applies a flat 90% discount to the repeated part whichever Claude model is picked.

That estimate is wrong for several models, because the price of a prompt-cache read, meaning input served from a cached prefix, differs by model:

- About 0.1× the base input price on most models
- 0.05× on Claude Opus 5.6 and Opus 5.5 ($0.20/MTok), and on Claude Sonnet 5.6 and Sonnet 5.5 ($0.10/MTok)
- 0.025× on Claude Fable 5.2 and Mythos 5.2 ($0.20/MTok), and on Claude Fable 5.1 and Mythos 5.1 ($0.25/MTok)

MTok means a million tokens. The estimate needs one read price per model, and the multiplier alone doesn't rank them: Sonnet 5.6 at 0.05× reads for less than Fable 5.2 at 0.025×.